**`terraform apply -refresh=false` and the `betas` list**

`terraform apply -refresh=false` is the command that the Anthropic Terraform provider's documentation gives for one situation on the `anthropic_beta_agent` resource. That resource has a `betas` list whose values are sent in the `anthropic-beta` header. If the API stops accepting one of those values, correct the list in the configuration and then run:

```shell
terraform apply -refresh=false
```